# One ngrok Address, Four Settings: A Comparison

In the Hello World Zoom App quick start from the Zoom plugin's zoom-apps-sdk skill (anthropics/knowledge-work-plugins repository), a locally running Express server is reached through an ngrok tunnel. The tunnel's https address is entered in four places, and it takes three different forms. The table uses the placeholder address `https://abc123.ngrok.io`.

| Setting | Where it lives | Form | Example value |
|---|---|---|---|
| `ZOOM_APP_REDIRECT_URI` | `.env` file | https URL plus `/auth` | `https://abc123.ngrok.io/auth` |
| Home URL | Marketplace Feature tab, Zoom App | https URL alone | `https://abc123.ngrok.io` |
| Redirect URL | Marketplace Feature tab, Zoom App | https URL plus `/auth` | `https://abc123.ngrok.io/auth` |
| Domain Allow List | Marketplace Feature tab, Zoom App | hostname only | `abc123.ngrok.io` |

Two of the rows carry identical values: the Marketplace Redirect URL and the `.env` redirect variable both end in `/auth`. The Home URL drops the path but keeps the scheme. The Domain Allow List entry drops both, so it has no `https://` prefix. The `.env` value is filled in before the server is started.

Two other values in `.env` do not come from ngrok at all. The Client ID and Client Secret are found under App Credentials for your app in the Zoom Marketplace (marketplace.zoom.us) and are copied from there into the file. With the redirect address filled in, the file looks like this, where the remaining placeholders are replaced with real values:

```ini
ZOOM_APP_CLIENT_ID=your_client_id
ZOOM_APP_CLIENT_SECRET=your_client_secret
ZOOM_APP_REDIRECT_URI=https://abc123.ngrok.io/auth
SESSION_SECRET=generate_a_random_string_here
```